Separate profiling by traffic kind is a latency practice for Claude API applications that serve more than one kind of traffic, such as an interactive path and a nightly job. Each kind gets its own profile, its own ranking of candidate changes and its own report, because a single blended number misleads. An application with just one kind of traffic needs no such split.